A platform engineer runs long Claude Code jobs inside temporary checkouts, and a nightly cleanup task sometimes wipes a checkout while a job is still going. She expected the job to crash, but it keeps running while every shell command it tries fails.

This is how Claude Code behaves when the working directory disappears. If the working directory of a `claude -p` run (Claude Code's non-interactive mode) or an Agent SDK session is deleted mid-session, the session keeps running. When a turn starts while the directory is missing, Claude Code emits a warning message in `stream-json` output, the newline-delimited JSON format selected with `--output-format stream-json`. Shell commands fail until the directory exists again.

She can watch the `stream-json` output for that warning and recreate the directory so that shell commands work again, or make the cleanup task skip checkouts that are in use.